Generative AI is one form of AI among others, so a course about the properties of "AI" has to say which kind it covers. That boundary is set early, ahead of the four core properties, in Claude Academy's AI Capabilities and Limitations course. There the subject is specifically generative AI, which is distinguished from the other forms.